Hamid's company keeps all its repositories in Azure DevOps, including one that holds the team's Claude Code plugin marketplace, a git repository from which colleagues install plugins. The clone address for that repository doesn't end in `.git`, and he has been considering a mirror on another host only to get an address of the familiar shape.

The mirror isn't needed on a current version. Claude Code 2.1.72, released on March 10, 2026, added support for marketplace git URLs without a `.git` suffix, naming Azure DevOps and AWS CodeCommit as the cases in mind. Hamid can use the repository's address as it stands. The same release improved marketplace clone failure messages to show diagnostic information even when git produces no stderr, which helps if a clone still fails.